An improvement from roughly 50–57% accuracy to 78–88% is the reported effect of giving agents web platform guidance: the lower range was measured without it and the higher range with it. These numbers come from evaluation results cited in the Claude marketplace listing of the plugin that provides the guidance, Modern Web Guidance.